Retained copies under Enterprise Frontier Safeguards (EFS), a Claude Platform beta, are copies of API requests and responses that workspaces configured to retain data may keep. The existence of a copy doesn't mean that your team can read it. Reading is possible in two cases only: you have connected **Safety Case and Transcript storage**, or Anthropic has flagged the copy for your review.